**Q: First time using Claude's Message Batches API. Where do I tell Claude what role to play, for example a product-review summarizer?**

Put it in a system prompt, which supplies Claude with context and instructions such as a particular goal or role. In the beta `POST /v1/messages/batches` endpoint, that's the optional `system` parameter at the top level of each request's `params`, beside `messages`. It takes either a string or an array of text blocks. This excerpt of `params` uses a string:

```json
{
  "system": "You summarize product reviews in two sentences.",
  "messages": [{"role": "user", "content": "Great battery, weak speaker."}]
}
```